**From kickoff message to Notion page: how Field monitor's prompt and configuration meet (Claude Managed Agents)**

Prose instructions and YAML settings depend on each other in Field monitor, the Claude Managed Agents template for weekly briefs on a technical field. Two such dependencies sit at opposite ends of a run.

At the start, the agent's prompt expects a topic and a lookback window, with 7 days as the default window. It then searches arXiv, Hacker News, lobste.rs and blogs including those of OpenAI, Anthropic and DeepMind, along with well-known substacks. The message that sets a scheduled run going comes from the deployment, in a list called `initial_events`:

```yaml
initial_events:
  - type: user.message
    content:
      - type: text
        text: |-
          Run your scan for the past 7 days and write this week's digest.
```

This text states a window equal to the default. It does not mention a topic, the other input the prompt names.

At the finish, the prompt tells the agent to write a dated digest page under the team's field-watch database in Notion. What belongs on that page follows the prompt's filter: production accounts of what broke are signal, and old results repackaged with a new benchmark are noise. The route to Notion is configured in the frontmatter of `agent.md`, with an MCP server declaration and a toolset that cites it:

```yaml
mcp_servers:
  - name: notion
    type: url
    url: https://mcp.notion.com/mcp
tools:
  - type: mcp_toolset
    mcp_server_name: notion
```

The excerpt shows only the Notion entry of `tools`. The value of `mcp_server_name` repeats the server's `name`, and that repetition is what links the two entries.